Scores from Rafael's bulk test run look like nonsense. He sent 90 requests together, each of 30 cases to three Claude models, and paired the answers with his cases by position in the list.

Results from the Batch API can arrive in any order, so position tells him nothing. Each request needs a `custom_id`, a label that comes back with the result and lets him match it to the request. The label has to be unique within the batch. A case ID alone won't do here, because each case goes to three models. Joining the case ID to the model name solves it, as in `r041_claude-haiku-4-5`. In Python, the field is built like this inside each request:

```python
"custom_id": f"{case['id']}_{model}",
```

When reading results, Rafael looks answers up by `result.custom_id`.